**`phase()`, `log()`, and `args` in a workflow body**

`phase()`, `log()`, and `args` are available in the JavaScript body of a Claude Code dynamic workflow script, alongside the subagent functions `agent()`, `pipeline()`, and `parallel()`. `phase()` groups the agents that follow it under a title in the progress view. `log()` shows a message above the phases. `args` is a global holding the input passed to the workflow.

```javascript
log('Starting the route audit')
phase('Audit')
```

Claude Code reports a syntax error in the body when you run the workflow.